`anthropic-workspace-id` is a Claude API request header that carries a workspace ID. Set it when your API key is a personal key or a service account key scoped to the organization. The Anthropic TypeScript SDK (`@anthropic-ai/sdk`) has a per-request option for selecting the workspace, so the choice can be made on an individual call.